# A conversation about CMEK and the different kinds of ZDR

Two engineers were reviewing an architecture that called for zero data retention (ZDR) and a customer-managed encryption key (CMEK) at the same time.

**Priya:** A friend at another company says they run CMEK and ZDR together. Why does our plan for the Claude Platform workspace get rejected?

**Tom:** Ask which product they use. On Claude Enterprise, an organization can use CMEK alongside Claude Code ZDR. Our workspace is on Claude Platform with legacy zero data retention, called Legacy ZDR, and that can't share a workspace with CMEK.

**Priya:** What is the reason?

**Tom:** CMEK encrypts data that is stored. With Legacy ZDR on Claude Platform, Anthropic doesn't store our prompts or responses in the first place.

**Priya:** So on Claude Platform, a key and ZDR never meet?

**Tom:** They do in one arrangement, Enterprise Frontier Safeguards, or EFS. EFS is ZDR, and you can attach a key to a workspace that uses it. It is in beta.

**Priya:** If EFS is ZDR, what is there for the key to encrypt?

**Tom:** The workspace's Sealed Safety Data. EFS writes that data to storage that the customer owns. With a key attached, Anthropic encrypts the Sealed Safety Data under our key first and then writes it to our bucket.

**Priya:** And if we don't use EFS?

**Tom:** Then the workspace needs Standard data retention, which is 30 days. Those are the only two kinds of Claude Platform workspace that accept a key. Attaching also can't be walked back in place: after the key is on, data retention can't be turned off for that workspace.